Multi-agent fan-out has a prompt caching cost on the Claude API when workers build their own prompts. The cache is a prefix match on exact bytes, so N parallel workers that each assemble a slightly different prompt over the same context write N separate cache entries. None of them reads an entry written by another. Sharing the underlying material is not enough: small differences in the assembled prompt, together with running at the same time, leave every worker paying for its own write.